On his first day with a Zoom Contact Center web app, a freelance front-end engineer asks what the very first call should be, and what he has to declare so the app can read and follow the engagement an agent is handling.

The Contact Center web example in the Zoom plugin, a partner-built Claude plugin in anthropics/knowledge-work-plugins, begins by awaiting `zoomSdk.config` with version `"0.16.0"` and a list of five capabilities:

```javascript
await zoomSdk.config({
  version: "0.16.0",
  capabilities: [
    "getRunningContext",
    "getEngagementContext",
    "getEngagementStatus",
    "onEngagementContextChange",
    "onEngagementStatusChange",
  ],
});
```

Four of these names reappear later in the example's code. `getEngagementContext` and `getEngagementStatus` are passed to `zoomSdk.callZoomApi` to fetch initial data, while `onEngagementContextChange` and `onEngagementStatusChange` are the events it listens for. The fifth, `getRunningContext`, is declared but not called in the example. Because of the `await`, configuration finishes before the listeners are registered.